The example text for section 8.3.3.3 (Expectedness) of the clinical trial protocol template in Anthropic's anthropics/healthcare repository is offered as a guide to customize as needed. It opens with the placeholder <Insert role>, naming who will be responsible for determining whether an adverse event (AE) is expected or unexpected. It then states that an AE will be considered unexpected if its nature, severity or frequency is not consistent with the risk information previously described for the study intervention.